**Skipping the STS call from an EKS pod**

A workload running in an Amazon EKS pod can federate to the Claude API without calling AWS STS `GetWebIdentityToken`. The identity token is read from disk instead: the Anthropic SDK is pointed at a file that Kubernetes places in the pod. This saves two AWS configuration steps, at the cost of being unusable outside a pod. The approach shares its mechanism with Workload Identity Federation for Kubernetes, and the credential involved is the Kubernetes-projected service-account token.